A print shop's order-form tool ships helper programs with nothing but a list of file names, which says neither how to call them nor what comes back.

Anthropic's example for Agent Skills (instructions plus bundled scripts that Claude can run) uses a "Utility scripts" heading. Every entry has a bolded name, a brief purpose and a bash command:

````markdown
## Utility scripts

**analyze_form.py**: Extract all form fields from PDF

```bash
python scripts/analyze_form.py input.pdf > fields.json
```

Output format:
```json
{
  "field_name": {"type": "text", "x": 100, "y": 200},
  "signature": {"type": "sig", "x": 150, "y": 500}
}
```

**validate_boxes.py**: Check for overlapping bounding boxes

```bash
python scripts/validate_boxes.py fields.json
```
````

The entry for `analyze_form.py` goes one step further and shows its output, which is JSON keyed by field name with `type`, `x` and `y` values. The print shop's developer can copy this layout for each helper, adding an output sample where the script produces data.